# Worked example: one healthcare deal, from CRM search to talking points with Claude

A seller has a roughly $60K opportunity with a mid-market healthcare company of around 180 employees, and Claude is connected to the seller's CRM (customer relationship management system). The figures below illustrate one account.

**The request.** The seller gives Claude the industry, headcount, deal value, the product of interest (a patient engagement platform) and the buyer's worries about integration and implementation time. The prompt also asks what similar deals reveal about duration, usual closing price, typical issues and experienced reps.

**The brief.** Claude finds 9 comparable deals ($45K-$95K, 150-250 employees) closed in the last 18 months, 6 won and 3 lost. Its prep artifact, a scannable brief, reports:

- Wins averaged an 87-day cycle and a 12% discount.
- Losses ran 110+ days, with price the primary objection in notes.
- Integration concerns appeared in 7 of 9 deals.
- Deals reaching contract within 90 days won 75% of the time, against 33% for longer cycles.

A deal-by-deal breakdown, the winning reps' names and note excerpts about integration and timeline concerns are also included.

**The closest match.** The Meridian Health deal most resembles the current one, so the seller asks Claude for its full CRM record: all notes, the timeline of activities, who was involved, how it progressed through stages, and final contract terms.

**The call.** Finally, the seller asks for 5-6 talking points built on approaches that worked in the comparable wins, worded conversationally instead of as formal scripts.